**Token-economy evidence: how far to trust it**

Token-economy evidence refers to observations that smarter Claude model tiers finish a task with fewer tokens. In an eval-driven cost search it should be read as a direction only. The size of the saving varies with the workload's regime and with the specific pair of models compared, and the economies measured so far are single-draw readings. They support the statement that a higher tier tends to be more economical with tokens, without supplying a magnitude to plug into a projection.